Every Friday, an office manager called Tobias has Claude draft the staff newsletter, then spends twenty minutes trimming it, adding headings, inserting the forgotten parking reminder and toning down the exclamation marks.

All four of those edits can move into the prompt as output quality guidelines, which are a list of qualities that Claude's response should have. Such guidelines control four things: the length of the response, its structure and format, the specific attributes or elements to include, and tone or style requirements. Tobias can write one line for each:

```
Draft this week's staff newsletter from my notes.

Guidelines:
1. Keep it under 300 words
2. Use three short sections with headings
3. Include the parking reminder
4. Write in a calm, friendly tone
```

The list gives Claude a clearer target than "draft the newsletter" does, which makes the weekly drafts more consistent.